**Q: What happens to my Claude Code scheduled tasks if I burn through my plan's usage? Can I pay to keep them going?**

That depends on usage credits. When a scheduled task hits your subscription usage limit, organizations with usage credits turned on can keep running scheduled tasks on metered overage. Without usage credits, additional runs are rejected until your usage window resets.

Turn usage credits on at claude.ai/settings/usage. On Team and Enterprise plans, an admin turns them on for the organization at claude.ai/admin-settings/usage. Credits cover only the subscription usage limit, since the separate hourly limits on starting runs have no overage. Cloud scheduled tasks in Claude Code are in research preview.